**My host already loads skills from disk and treats MCP resources like a virtual filesystem. Do skills from an MCP server need to be handled differently?**

They can be consumed the same way. The Model Context Protocol (MCP) Skills Extension, SEP-2640 (created 2026-04-23), adds three methods: `skills/list`, `skills/get`, and the optional `resources/directory/read`. Everything beyond those rides on existing protocol surface, with each file of a skill directory exposed as an MCP resource. As a result, a host that already treats MCP resources as a virtual filesystem can consume MCP-served Agent Skills identically to skills on the local filesystem. SEP-2640 is Final and doesn't reflect later protocol changes, so check the current MCP specification before you build.